**Spotting failing polls on the autoscaling orchestrator**

Failing polls don't change the status code of the health check on the orchestrator, the optional process that starts runners as sessions queue in Claude Code self-hosted environments (Team and Enterprise, public beta). A live process always answers `200`. Readiness and alerting should therefore follow the body's `connected` field, which says whether the latest poll succeeded; when it is `false`, `last_error` gives the reason. Spawn request counts by state sit alongside them in `queue_counts`. All three come from `/healthz` on the orchestrator's health port.